**Session-only deny and ask rules stop a renderer switch**

Nadia wrote a Claude Code hook that blocks a risky command for the current session only. Since then, moving to the fullscreen display fails with the reason `permission rules set for this session only`.

The `/tui` command changes renderers by restarting the Claude Code process. It refuses with that reason when a permission update (a rule change sent by a hook or an SDK caller) added deny or ask rules with the `session` destination. Claude Code can't pass them to the restarted process, so it shows `Cannot switch renderers in this session` and changes nothing.

Allow rules are the exception. Session-scoped allow rules don't trigger the refusal: a restart drops them, and Claude Code prompts again instead. Nadia can run `/tui fullscreen` in a session without her hook's deny rule, and the saved `tui` setting applies to later sessions.